A solo advisor has a yearly check-in with a retired couple on Thursday and wonders how far back the prep will read their messages. A promise from last spring could still be unanswered.

The `/pre-meeting` skill in Anthropic's Claude for Financial Advisors plugin, which builds a client review prep document, ties the email search to the review's timeframe. It has Claude search correspondence with the household's email address, in a mail tool such as Gmail or Outlook, over roughly the last 3-4 months for a quarterly review and about 12 months for an annual review. An ad hoc review gets whatever window is appropriate to it.

Since this meeting is annual, the advisor gives the household and says "annual," and the search covers about a year. The timeframe is a required input. If it is missing the skill asks, and it defaults to quarterly when the advisor doesn't care which.